For next week's class, a college instructor wants practice data in a database, a way to show its structure, and a check for any warnings on the account. He reads the tool list of the MongoDB Atlas plugin for Claude to see what fits. Four of the listed tools concern data:

```
aggregate
aggregate-db
collection-indexes
collection-schema
```

They line up with the plugin's stated ability to run aggregations and to inspect schemas and indexes. Two further tools in the marketplace listing relate to his other needs:

```
atlas-list-alerts
atlas-load-sample-dataset
```

By their names, `atlas-load-sample-dataset` concerns loading a sample dataset and `atlas-list-alerts` concerns listing alerts. The instructor uses the plugin through Claude in natural language.